To be thorough, the developer of a ski-resort snow-report generator put the workspace value in two places: the variable for Google Cloud and a similar-looking one carried over from an older shell profile. His wrapper around the `ant` CLI also passes `--workspace-id`.

The generator uses Claude Models on Google Cloud (Anthropic managed), the Claude API that Anthropic operates through a Google Cloud project. The duplication does harm here. Both `ANTHROPIC_WORKSPACE_ID` and `--workspace-id` make `ant` send a header that this platform refuses. On this platform the workspace ID travels in the URL.

With the latest `ant` (1.43.0 or later), he removes the flag from the wrapper and keeps only the Google Cloud variable:

```bash
unset ANTHROPIC_WORKSPACE_ID
export ANTHROPIC_GOOGLE_CLOUD_WORKSPACE_ID="wrkspc_..."
```

The flag that fits this platform is `--google-cloud-workspace-id`.